In a Slack channel shared between a publisher and a translation agency, an editor notices something uneven. Claude sometimes chimes in on her colleagues' posts unprompted, but when a translator posts a new question without tagging anyone, Claude doesn't act on it.

Claude Tag handles the two sides of a Slack Connect channel, a channel shared with another company, differently. While the channel's **Respond automatically** setting is on, messages from your own members that don't mention Claude reach it, and Claude may reply to some of them on its own. Outside the threads Claude is part of, messages from the other company's people that don't mention Claude reach it only as context, not as requests.

To get an answer, the translator mentions `@Claude` or replies in a thread Claude is already part of.